**Q: Our admin list has three requests for Claude Desktop: control the iOS Simulator, control lasting approvals for MCP write tools, and size the VM disk. Do settings exist for these?**

All three arrived as MDM (device management) keys in Claude Desktop v19.9903.0 (2026-12-10). The boolean `iosSimulatorEnabled` allows the iOS Simulator, the boolean `mcpWriteToolsAlwaysAllowEnabled` allows persistent approvals for write tools, and the integer `coworkVmDiskSizeGB` sets the workspace VM disk size. In local-file or Bootstrap JSON:

```json
{
  "codeSurface": { "iosSimulatorEnabled": "<boolean>" },
  "mcp": { "writeToolsAlwaysAllowEnabled": "<boolean>" },
  "workspace": { "vmDiskSizeGB": "<integer>" }
}
```

The disk key also has a newer name, `workspaceVmDiskSizeGB`. Both names work from 19.28495.0 on. Earlier versions read only `coworkVmDiskSizeGB`, and on Linux they can refuse a whole settings file that holds the new name.